**Q: I opened the Dockerfile in the claude-quickstarts OpenShell demo and there's no entrypoint. Is that on purpose? What do the image and the agent file contain?**

It is deliberate: NVIDIA OpenShell ignores an entrypoint, so the `Dockerfile` has none. The image starts from `debian:12-slim` and adds `ant`, pinned at 2.0.0 through `ARG ANT_VERSION` and checked against a pinned SHA-256. It also has `rg`, `git`, `curl`, `jq`, a non-root user and `/workspace`.

The agent file, `agents/openshell-demo.md`, pins the toolset that `ant beta:worker run` serves:

```yaml
tools: [{type: agent_toolset_20260401}]
```

That file also turns off `web_fetch` and `web_search`. Those tools run on Anthropic's side and do not pass through the sandbox, so turning them off leaves the sandbox as the agent's only route to the network.